**Workflow Builder for GoHighLevel: an overview**

Workflow Builder for GoHighLevel is a plugin in the Claude marketplace for people who run automations, also called workflows, in GoHighLevel. Its listing describes three main jobs. The plugin explains in plain words what existing automations do, it finds mistakes before customers do, and it turns a simple description into a ready workflow.

Creating a workflow and launching it are kept apart. According to the listing, a new workflow is saved as a draft, and it goes live only after the user gives a separate yes.

The plugin has two kinds of components. The first is a connector named Makebox Ghl, which connects to `mcp.makebox.ai`. The listing says that users get all MakeBox tools for GoHighLevel, not only those for workflows. It puts the total at more than 700 actions, covering contacts, conversations, calendars, deals, invoices, emails, social posts, AI agents and more.

The second kind is a set of eight skills, each written for one type of request:

- `audit-automation`
- `change-automation`
- `check-automation-results`
- `design-automation`
- `explain-automations`
- `more-gohighlevel-tools`
- `publish-automation`
- `trace-contact`

Seven of the eight concern workflows directly, while `more-gohighlevel-tools` deals with the rest of GoHighLevel.

On plans, the listing states that one MakeBox plan covers all the tools and all MakeBox plugins for GoHighLevel.